Inheriting a storage stack from a departed colleague, the new engineer on a trail-map Q&A bot reruns the deploy with fewer parameters. She expects the omitted ones to fall back to what the template file says. They do not.

An Enterprise Frontier Safeguards (EFS) S3 stack is updated by rerunning the `aws cloudformation deploy` command with its `--parameter-overrides` part. A parameter left out keeps its old value, even if the file has another, so a new value has to be passed explicitly.

Some parameters are not for updating. A wrong `RoleDigest`, the 20-character value in the role names, is corrected before "Test setup" has passed by deleting the stack and its unused bucket, then deploying again. Later on, changing `BucketName`, `OrganizationId` or `UserProfileId` cuts off Anthropic's access to that bucket, so she passes those three unchanged.